An agent, in Claude Managed Agents (beta), is the definition of a model, a system prompt and the tools available to it. The Python SDK builds one from `name`, `model`, `system` and `tools` arguments and returns an object carrying an `id` and a `version`.

```python
from anthropic import Anthropic

client = Anthropic()

agent = client.beta.agents.create(
    name="Coding Assistant",
    model="claude-opus-5-6",
    system="You are a helpful coding assistant. Write clean, well-documented code.",
    tools=[{"type": "agent_toolset_20260401"}],
)

print(f"Agent ID: {agent.id}, version: {agent.version}")
```

The `agent_toolset_20260401` entry enables the prebuilt agent tools.